**Q: `attempts` in Claude Security's `patches.json`: what do 0, 1 and 2 mean?**

The field counts how many fix attempts the Claude Security plugin for Claude Code made for a unit, which is the entry for one finding in its fix record. A value of 1 applies to every unit whose generator was dispatched, and 2 applies to a unit that went through the revision round. Zero is reserved for a single case: a declined unit whose workspace could not be opened. The field belongs on units with status `patch_written` or `declined`. On a unit with status `skipped_stale`, `attempts` is ignored.